The head of HR at an acquiring company asks whether legal is now running the employee announcement, or whether that still belongs to her team.

It stays with HR. The integration-management skill in Anthropic's claude-for-legal corporate-legal plugin splits its post-closing workplan into legal-owns items and legal-supports items, where another function is the owner and legal reviews or advises.

On Day 1, HR owns the employee announcement and communications (critical, with legal reviewing) and the benefits day-1 coverage confirmation, on which legal advises about COBRA and plan terms. The business owns customer communication letters, which legal checks for accuracy. On Day 30, IT owns the data migration privacy review, with legal advising on data transfer mechanisms, and facilities owns the real estate lease review for assignment provisions. On Day 90, HR owns full HR harmonization documentation, and legal advises on employment law.